Months after her team finished setting up analytics, a product owner at a recruiting software company is about to release a new interview calendar and a reworked candidate search. Her tracking plan describes neither of them.

For this case the Product Tracking Skills plugin, listed in the Claude plugin marketplace, has the /product-tracking-instrument-new-feature skill. It updates the tracking plan when features ship or change, so it applies to both the new calendar and the altered search. The other six skills take a product from business case to generated code, while this one is meant for use as the product evolves. The plugin's listing also suggests a plain-language prompt that suits her situation: "what tracking does this new feature need?"